Teams that want to build production-ready AI agents with Claude can watch an on-demand technical session offered jointly by Anthropic and Mesh-AI. It sets out to teach the basics of agentic AI, to look at how European customers have deployed agents in the real world, and to show how agents can be evaluated and deployed safely at scale. Billed as a technical deep-dive, this webinar carries the title "Building with Claude in Europe: Agent Fundamentals."